A wine shop's pairing helper sends 80 trusted vineyard and review sites along with every Messages API request. The developer is moving it to Claude Managed Agents (beta header `managed-agents-2026-04-01`) and asks whether the site list carries over unchanged.

The field names do: both products use `allowed_domains` (only these hosts) and `blocked_domains` (never these hosts). The location changes. With the Messages API, the list goes on the `web_search` or `web_fetch` tool in the request. With Managed Agents, it goes on the agent toolset, in that tool's `configs` entry:

```python
{
    "type": "agent_toolset_20260401",
    "configs": [{"name": "web_search", "allowed_domains": ["docs.example.com"]}],
}
```

Size matters too. A Managed Agents list holds at most 64 domains, so the 80 entries must be cut down. A tool's entry covers its subdomains, so several hosts under one parent domain can share an entry.